**Oversized screenshots in computer use and browser use**

An agent that returns a screen capture to the Claude API as a `tool_result` should shrink it to fit the called model's long-edge and visual-token limits, then map the click points it receives back to real screen pixels. What happens when that step is skipped depends on the tool version. Earlier computer tool versions treat the capture as an ordinary image and downscale it. Rejection of the oversized screenshot, with no resize, is the behavior of `computer_toolset_20260801` and `browser_toolset_20260801`.